Over the phone, a support technician tells a records clerk to click **Plugins** in the sidebar so they can check which add-ons she has. The clerk reads out every sidebar entry, and that word is not among them.

She is probably running an older Claude Desktop. For Claude for Government users on versions earlier than 18.57950.0, the sidebar item is **Customize**, and the user's plugins are on its **Plugins** tab. Plugins are packages that add capabilities such as skills, slash commands, sub-agents, and hooks to Claude. The technician should have her select **Customize** and then the **Plugins** tab. To see the plugins that her administrators offer, she also selects **Discover**, a step that applies on versions earlier than 19.9903.0 (the label is **Browse** before 2.2553.0).